An organization on a Team or Enterprise plan may want its members to reach Claude through one common identity whose access an admin has set up. That shared identity is `@Claude`, and the Claude Code integration that runs it is called Claude Tag. Those two plans, Team and Enterprise, are the ones on which it is offered.